**Making a gateway deployment selectable in Claude Code**

To see a row labeled "Opus via Gateway" in the `/model` picker, give Claude Code three values: the gateway's model ID, a display name and a description. Timing matters, since the environment is read when Claude Code starts. A running session needs a restart to see the values, and a new one needs them exported ahead of the `claude` command. The variables that carry them are these:

```bash
export ANTHROPIC_CUSTOM_MODEL_OPTION="my-gateway/claude-opus-5-5"
export ANTHROPIC_CUSTOM_MODEL_OPTION_NAME="Opus via Gateway"
export ANTHROPIC_CUSTOM_MODEL_OPTION_DESCRIPTION="Custom deployment routed through the internal LLM gateway"
```